Asking several questions about one book suits a cached batch on the Claude API. Put the book in a `system` text block carrying `"cache_control": {"type": "ephemeral"}`, repeat that system content unchanged, and vary just the ID and the question. In Python, wrap each set of `MessageCreateParamsNonStreaming` params in a `Request` and pass the list to the Message Batches method `client.messages.batches.create`.

```python
import anthropic
from anthropic.types.message_create_params import MessageCreateParamsNonStreaming
from anthropic.types.messages.batch_create_params import Request

client = anthropic.Anthropic()

questions = {
    "my-first-request": "Analyze the major themes in Pride and Prejudice.",
    "my-second-request": "Write a summary of Pride and Prejudice.",
}

batch = client.messages.batches.create(
    requests=[
        Request(
            custom_id=custom_id,
            params=MessageCreateParamsNonStreaming(
                model="claude-opus-5-6",
                max_tokens=1024,
                system=[
                    {"type": "text", "text": "You are an AI assistant tasked with analyzing literary works.\n"},
                    {
                        "type": "text",
                        "text": "<the entire contents of Pride and Prejudice>",
                        "cache_control": {"type": "ephemeral"},
                    },
                ],
                messages=[{"role": "user", "content": question}],
            ),
        )
        for custom_id, question in questions.items()
    ]
)
```